**How a turn should end: three cases for Claude Fable 5**

The last message of a turn is what the user reads first on returning. Prompts for Claude Fable 5 can shape that message for three situations.

*The user wanted an opinion.* Some messages describe or ask without ordering a change. The right ending is a set of findings, with nothing modified:

```text
When the user is describing a problem, asking a question, or thinking out loud rather than requesting a change, the deliverable is your assessment. Report your findings and stop. Don't apply a fix until they ask for one.
```

*The work cannot continue without the user.* In a long-running workflow, three conditions justify a pause, and one compact instruction replaces a catalog of cases:

```text
Pause for the user only when the work genuinely requires them: a destructive or irreversible action, a real scope change, or input that only they can provide. If you hit one of these, ask and end the turn, rather than ending on a promise.
```

Here the ending is a question, not a statement about work still to come.

*The work is finished.* A brevity prompt opens with "Lead with the outcome." The first sentence says what happened or what was found, which is what a user means by "just give me the TLDR." Reasoning and supporting detail follow it.

The same brevity prompt also governs how a report gets shorter. It treats readable and concise as separate qualities and gives readability priority. Claude Fable 5 is told to cut by selection, dropping any detail that would not change the reader's next step. It is told not to cut by compression, which rules out fragments, abbreviations, jargon and arrow chains like A → B → fails.